**Q: My `toolPolicy` allows `pull_request_review_write` by name, and that used to skip the prompt in Claude Desktop. Did I break my config?**

Your config is probably fine. For `managedMcpServers` entries with `server: "github"`, Claude Desktop v4.29.0 (2026-10-27) made `pull_request_review_write` ask before every call whatever `toolPolicy` says. Where Claude can show no prompt, the call is refused. `toolPolicy` can still block the tool, but it can no longer allow it without a prompt.

The same release updated the GitHub connector to github-mcp-server v2.0.2. Its new tools that make changes also ask before every call, with a difference: `toolPolicy` can allow those, either by name or with `"*"`.